A computer science student has a Zoom webhook server running on her laptop at port 3000. She wants real events to reach it while she is still writing code, but Zoom only sends to publicly accessible HTTPS endpoints.

For local development, the webhook server example in the partner-built Zoom plugin uses ngrok, which exposes the local server at a public URL:

```bash
# Install ngrok
npm install -g ngrok

# Start your server
node server.js

# In another terminal, expose to public URL
ngrok http 3000
```

The server keeps running in the first terminal while `ngrok http 3000` runs in the second. The student then takes the HTTPS URL that ngrok provides, adds the `/webhook` path, and enters the result in the Zoom webhook configuration. The example's sample address is `https://abc123.ngrok.io/webhook`.